**Four mistaken beliefs about context space on the Claude API**

A Claude model's context window is its working memory: everything that it can reference while responding, plus the response. These beliefs about it cause planning errors.

**"Caching my system prompt gives me more room."** It gives none. A cached prompt prefix still occupies the window token for token. Prompt caching affects billing for those tokens and has no effect on whether they count.

**"Only text uses up the budget that Claude sees."** Claude Sonnet 4.5 and Claude Haiku 4.5, the only models with context awareness (automatic tracking of remaining context), receive `<budget:token_budget>200000</budget:token_budget>` from the API. That figure is the 200k-token window available to the request on either model, and image tokens are counted in it.

**"Compaction works on any Claude model."** Server-side compaction, which summarizes earlier conversation on the server so that it can run past the window limit, has a defined model list: Claude 4.6 and later models, and Claude Mythos Preview. It is also in beta. A project on Claude Haiku 4.5 is outside that list.

**"Compaction and context editing are two names for one thing."** They serve different needs. When conversations routinely get near the limit, server-side compaction is the feature to use, and it is the primary strategy for long-running conversations and agentic workflows. Context editing adds strategies for more specialized cases, namely clearing old tool results and managing thinking blocks from earlier turns.